Launch checklist for a ceramics studio's kiln-scheduling agent: the Linux server is up, the job-running process is installed, and nobody has yet made a place for the agent's saved firing notes to land.

On Claude Managed Agents (beta), those notes live in a memory store, which a self-hosted worker downloads into a directory under `/mnt/memory`. One command, run before the worker starts, creates that parent and makes it writable by the user the worker runs as:

```bash
sudo mkdir -p /mnt/memory && sudo chown "$USER" /mnt/memory
```

Stop there, since the worker creates each store's own directory and fails the work item if that path already exists.

A colleague testing on a Mac should skip this command. The macOS root volume is read-only, so `mkdir` can't create `/mnt`. Macs use a link to the data volume, defined in `/etc/synthetic.conf`.